Wei manages software packaging for a chain of clinics. Half the analysts work in a terminal, the rest prefer a desktop window, and he wants to know which builds to push before next week's change. The clinics' Primary Owner will apply the HIPAA configuration, the Claude Enterprise setting for organizations that handle protected health information and have a Business Associate Agreement with Anthropic.

The configuration has two version floors: Claude Code v2.1.285 or later, and Claude Desktop v2.19675.0 or later. Since his organization uses both the terminal and the Claude Desktop app, Wei has to update both of them, ideally before the configuration is applied. Running `claude --version` shows the Claude Code version on a computer.

Pinning those exact builds permanently won't work, because Anthropic raises the minimum version over time.